Elena manages a design studio whose data is held in Plintify. She has connected it to Claude and wonders how the studio's documents and price sources can be looked up from there.

The Plintify plugin includes a skill on exactly this, `dati-dello-studio`, which explains how to read a firm's data when Plintify is connected to Claude. That connection is the condition under which the tools are present. The listing names tools such as these:

```
elenca_documenti
cerca_nei_documenti
leggi_documento
elenca_fonti_di_prezzo
cerca_voci_di_prezzo
```

In English, the first three names mean list documents, search in the documents and read a document. The other two mean list price sources and search price items. These five are examples and do not make up the whole set. The plugin's connector, named Plintify, connects to app.plintify.com.